To compare how different models handle book-length translation, a small publisher is building a test harness. Each run condenses finished chapters and carries the most recent editor exchanges forward unaltered, and the developer wants as many candidate models as possible.

The Claude API gives the widest choice for keep-tail compaction, the beta feature (`compact-2026-09-04`) that summarizes older turns and keeps recent ones word for word. Its Messages API lists 18 models. The Fable family contributes Claude Fable 5.2, 5.1 and 5. Mythos adds Claude Mythos 5.2, 5.1, 5 and Claude Mythos Preview. Six are Opus models: Claude Opus 5.6, 5.5, 5, 4.8, 4.7 and 4.6. The rest are Claude Sonnet 5.6, 5.5, 5 and 4.6, plus Claude Haiku 5.5. Every other platform lists fewer; none of them includes Claude Mythos Preview.